**Which API call actually ties my token to the agent?**

*Experienced dev, new to this product. My Claude Managed Agents design uses a GitHub MCP server. At what point does the credential bind?*

It binds at `sessions.create()`, the call that sets up a session, which is one run of the agent. Credentials are therefore needed at session setup and not while you are designing the agent config.

In practice you can settle the tools, skills, model and system prompt, and decide that the agent will use the GitHub MCP server, without having the credential in hand. Note during design that the server will need one, and have it ready by the time you call `sessions.create()`.